To stop Claude Code from sending operational telemetry to Anthropic for all developers covered by an organization's policy, the managed settings need one key holding one variable. The key is `env`, the variable is `DISABLE_TELEMETRY`, and the value is a quoted `1`:

```json
{ "env": { "DISABLE_TELEMETRY": "1" } }
```

Coverage extends only as far as the policy does. A session that skips server-managed settings can keep sending telemetry unless this JSON also arrives by MDM or in a `managed-settings.json` file on the machine.